How a paid time off (PTO) policy applies to part-time employees is the sort of question that a Claude marketplace listing files under Policy Guidance. The prompt shown there is "Summarize our PTO policy and how it applies to part-time employees." It is the last of four example prompts, following ones for performance review, compensation analysis and onboarding, on the listing for the Human Resources plugin for Claude.